A recipe chatbot sends short prompts with no caching. Its developer added the refusal's token to retries on a second Claude model, expecting the refused call to be refunded, and found nothing to save.

Fallback credit, a beta on the Claude Messages API, covers only the tokens that the refused request read from the prompt cache. On the retry, that part is billed at the cache read price and not the higher write price. The refusal and the retry's other tokens are billed as usual, so a request that read nothing from the cache has nothing to credit.

The feature pays off for long cached conversations or system prompts. As an example, with 100,000 cached tokens and a fallback model whose input price is $5 USD per million tokens, caching them again costs $0.625 USD without the token and $0.05 USD with it.